Keycloak can serve as the authorization server for workload authorization grants, the grants that a self-hosted Claude Managed Agents deployment signs. The open-source identity and access management server accepts these grants, yet it performs no check of `typ`, `agent_id`, or `resource`. Specific setup steps compensate: a required `platform` claim replaces the `typ` check, one user per agent replaces the `agent_id` check, and a dedicated realm replaces the `resource` check. An administrator completes every step and leaves all other Keycloak defaults as they are.